If you no longer want emails about high-risk sessions and paused agents from risk detection in self-hosted Claude Managed Agents, ask an administrator. They delete your address from the recipient list and apply the change. Silencing the emails for everybody works differently: the `mail` section has to be removed, since the server won't start with no addresses listed. The list in question is `mail.recipients`.